Hannah's home-repair app already sends simple text questions to Claude on AWS. Now users want to upload photos of broken fixtures, some questions call for more careful reasoning, and she resends the same long instructions with every request. She suspects that Claude has features for these cases but doesn't know how to set them up.

The Claude Academy course "Claude with Amazon Bedrock" lists this among its learning outcomes: configuring and optimizing Claude's advanced features, including extended thinking, vision capabilities, and prompt caching. Hannah can study vision for the photos, extended thinking for the harder questions, and prompt caching for the repeated instructions. The course runs 8 hours and asks for Python proficiency, basic JSON handling, and an AWS account with Bedrock access.